Priya volunteers as the systems person for a community theater. While reviewing Terraform state for the box-office channel, where Claude Tag is set up, she sees an identifier that begins with `slch_` and does not look like the `C0456EFGH` style of channel ID that Slack uses.

The value is expected. The Anthropic Terraform provider, in public beta, documents `anthropic_beta_claude_tag_slack_channel` as the resource for a Slack channel set up for Claude Tag. Under `sources.instructions` and under `sources.model` there is a `slack_channel` block, and that block contains one string, `slack_channel_id`. It is described as "The channel's identifier, starting with `slch_`."

The attribute is read-only, so Priya does not set it. The two paths are `sources.instructions.slack_channel.slack_channel_id` and `sources.model.slack_channel.slack_channel_id`. Slack's own channel identifiers are a separate format that starts with `C` or `G`.